**Code execution, zero data retention and HIPAA**

*The sandbox seems throwaway, so I assumed code execution on the Claude API counts as zero data retention. Is that so? And what's its HIPAA status?*

It is eligible for neither. The code execution tool, which lets Claude run Bash commands and file operations in a server-side sandbox container, is not eligible for zero data retention (ZDR). Container data is retained for up to 30 days, including execution artifacts, uploaded files and outputs. The tool is also not HIPAA eligible.

Both statuses apply to `/v1/messages` requests that use the `code_execution` tool.